**Exporting Claude memory without opening Settings**

Getting a copy of one's Claude memory doesn't require a trip through Settings. A person on the legacy memory experience, meaning an account with Memory under Settings > Capabilities or a Generate memory from chat history setting, can obtain it inside a conversation. The person asks Claude: "Write out your memories of me verbatim, exactly as they appear in your memory." The resulting text serves as the exported memory, ready to be kept as a backup or taken to another AI service.